Deciding whether a skill's test run met its assertions means comparing every assertion with the outputs that the run produced. Claude can hand this work to a grader subagent or do it inline, and in either case the grading draws on `agents/grader.md`. Each run directory then receives a `grading.json` file holding the results. This is how the skill-creator skill, published by Anthropic in the claude-plugins-official GitHub repository, specifies the grading of runs.